While writing an internal wiki page about a museum's audio-guide script generator, a developer wants one accurate paragraph on what special data arrangements the Azure route to Claude offers and how a customer gets them.

Claude in Microsoft Foundry has two, and both are obtained by request:

- **Legacy zero data retention (Legacy ZDR)** is available to eligible customers and subject to Anthropic's approval.
- **HIPAA readiness** is for organizations that handle protected health information (PHI). Claude in Microsoft Foundry is an eligible service if the organization meets the requirements.

The wiki should describe both as conditional. Anthropic's page "Data handling on Claude in Microsoft Foundry" gives the requirements and says whom to ask, and anyone with data retention or HIPAA requirements should read it before sending data.